Diego is exploring an unfamiliar repository before changing anything. During that exploration Claude proposes an `rm` aimed at the working directory itself, and he wants to know whether he will get a say.

He is in Claude Code's `plan` mode, and the command is a critical-path removal, meaning a delete of a location such as `~` or the working directory. By default, `plan` mode asks him to approve it.

One exception applies. When the classifier, the model that reviews actions in `auto` mode, reviews commands during planning and no bypass permissions are available, Claude Code handles the removal as `auto` mode would. Unless the classifier decides it, Diego is then asked in the terminal, with a time limit on Claude Code v2.1.281 and later. The removal is denied where that prompt isn't available, such as outside the terminal.